**`sshHostProgramsPreinstalled` and older program versions**

`sshHostProgramsPreinstalled` gained a fallback in Claude Desktop v19.39161.1 (2026-12-17) on third-party (3P) deployments. If an SSH host lacked the exact versions that Claude needed, Claude used older ones from the folder that the administrator fills. The fallback had limits. Claude Code could be up to ten versions older, but not older than 2.1.347. The SSH helper had to come from the December 15, 2026 release or a later one.